Before a Python back end can post to `https://auth.claude.com/v1/oauth/par` in the Sign in with Claude beta, it generates three random strings and computes a fourth value, doing so again on each sign-in click. Both `state` and `nonce` come from `secrets.token_urlsafe(32)`. The code verifier comes from `secrets.token_urlsafe(64)`. The computed value is the code challenge, sent with `"code_challenge_method": "S256"`, and authlib supplies the function for it, `create_s256_code_challenge`:

```python
from authlib.oauth2.rfc7636 import create_s256_code_challenge

code_challenge = create_s256_code_challenge(code_verifier)
```